Portfolio materials for an AI scan might be reached through MCP servers (a data room, SharePoint, Google Drive, or a portfolio-ops database when one is connected), sit in a local folder holding quarterly decks, financials and board packs, or arrive as uploaded PDFs, PowerPoint or Excel files. Claude is instructed to lay out these options and ask where the materials are, rather than assume. This is the first step of the `ai-readiness` skill in Anthropic's anthropics/financial-services repository.